An 800-student CS1 course at UC Berkeley was the setting for a deployment of an AI teaching assistant whose results appeared at SIGCSE 2025, a top CS Education conference. Student satisfaction, collaboration and question volume all increased significantly, according to Yoonseok Yang, who published the paper together with UC Berkeley researchers. The assistant was the AI TA from Pensive, the company Yang co-founded, which uses Claude for most of its product features.